**I basically live in Claude Code all day. Can I deal with Claude Security findings from there instead of switching tools?**

Yes. Anthropic's October 21, 2026 announcement says that Claude Security, its product for finding vulnerabilities in code repositories, is available as an MCP connector in both Claude.ai and Claude Code. With the connector, an engineer can pull up a finding, ask Claude about it, start the fix, and mark the finding resolved, all in the same session. That version of Claude Security was released in public beta for Claude Enterprise customers.